**House style sheet for Agent Skill instruction text**

These rules apply to `SKILL.md` and the other Markdown files in an Agent Skill, the bundle of instructions and scripts that Claude uses on Claude Platform. Rules 1 and 2 address two anti-patterns that Anthropic warns against: Windows-style paths and too many options.

**Rule 1. Separate path segments with `/`.** Write `scripts/helper.py` and `reference/guide.md`, never `scripts\helper.py` or `reference\guide.md`. Working on a Windows machine earns no exemption. The backslash form causes errors on Unix systems, and the forward-slash form works across all platforms.

**Rule 2. Name one tool, then the exception.** A line such as "You can use pypdf, or pdfplumber, or PyMuPDF, or pdf2image, or..." is confusing. State a default and add an escape hatch, meaning an alternative tied to a specific special case. Several approaches may appear only when that is necessary.

````markdown
Use pdfplumber for text extraction:
```python
import pdfplumber
```

For scanned PDFs requiring OCR, use pdf2image with pytesseract instead.
````

**Rule 3. Describe each script the same way.** Follow Anthropic's example "Utility scripts" section: the script name in bold, a short purpose, then a bash command.

````markdown
**validate_boxes.py**: Check for overlapping bounding boxes

```bash
python scripts/validate_boxes.py fields.json
```
````

**Rule 4. Show the shape of structured output.** In that same example, `analyze_form.py` is invoked as `python scripts/analyze_form.py input.pdf > fields.json`, and its entry displays the resulting JSON, where each field name maps to `type`, `x` and `y`:

```json
{
  "field_name": {"type": "text", "x": 100, "y": 200},
  "signature": {"type": "sig", "x": 150, "y": 500}
}
```